**Q: I'd like to keep web fetch but make it harder for data to leak out through it. Is it all or nothing?**

No. Disabling Claude's web fetch tool entirely is one option against data exfiltration, and three parameters offer narrower controls:

- `allowed_domains` restricts fetching to domains that you know are safe.
- `max_uses` limits how many fetches happen in a turn. Under Resumable Messages, which are in beta, a turn resumed with a resumption token can exceed it. Managed Agents don't have this parameter.
- `url_sources` stops client-side tool results, the output of tools that your application runs, from counting as a place where fetchable URLs can come from.

The general warning still holds: use web fetch only in trusted environments or with non-sensitive data.